**Q: To cut down on round trips, I'd like to collect a batch of tool calls from my Managed Agents session (async tools on) and then answer them all in order. Any problem with that?**

Yes: the calls you're waiting to collect may not show up. In a Claude Managed Agents session with async tools, the server can hold back a call until you have answered others, so a client that waits for more calls first can end up waiting on something its own silence is delaying.

Answer what you have as it arrives. You can send answers while the session is still `running`, and order doesn't matter, so a quick call that arrived second can get its result before a slow one that arrived first.